Lena works in a repository where creating separate git worktrees is impractical, yet she wants Claude Code's background sessions to make edits. She has also heard from a teammate who lost ignored local files when a worktree was cleaned up.

Claude Code 2.1.143 added a setting for her first problem:

```
worktree.bgIsolation: "none"
```

With it, background sessions edit the working copy directly without `EnterWorktree`. The setting was meant for repos where worktrees are impractical. The same release changed cleanup as well. When `git worktree remove` fails, worktree cleanup no longer falls back to `rm -rf`, which prevents the loss of gitignored or in-progress files. Lena's teammate, who still uses worktrees, benefits from that second change on 2.1.143 or later.